**My app just refreshed a user's OAuth token. I assume I have to build a whole new vault for Managed Agents now?**

No, the existing credential can be rotated in place. In the Claude Managed Agents PHP SDK (beta namespace), a vault holds MCP server credentials, and `$client->beta->vaults->credentials->update` changes one of them:

```php
$client->beta->vaults->credentials->update(
    $credential->id,
    vaultID: $vault->id,
    auth: [
        'type' => 'mcp_oauth',
        'access_token' => 'xoxp-new-...',
        'expires_at' => '2026-05-15T00:00:00Z',
        'refresh' => ['refresh_token' => 'xoxe-1-new-...'],
    ],
);
```

The credential's ID comes first, as a positional argument, and the vault's ID follows as the named argument `vaultID`. Within `auth`, state `'type' => 'mcp_oauth'` again, then supply the new access token, its expiry and the new refresh token under `refresh`.